A Compliance API bug that lasted until December 11, 2026 affected the generated-file download and metadata endpoints. Given an ID starting with `claude_file_`, they responded with a 400 error, `Invalid claude_gen_file_id format`, so an export could end up without some files. The December 28, 2026 release notes gave two recovery routes. Anyone who received the error should retry those IDs. Anyone who no longer had the IDs should export the chats again and download whichever files were missing.